Rafael is updating both halves of an architecture firm's drawing archive: a server that hands out files and a client that also talks to older third-party servers. His server still answers -32002 when a drawing does not exist.

Under the Model Context Protocol (MCP) specification version 2026-07-28, codes defined by earlier protocol versions stay reserved and will not be reused. Implementations of this version MUST NOT emit two of them:

- `-32002`: resource not found, used in 2025-11-25 and earlier, and replaced by `-32602`.
- `-32042`: URL elicitation required, used in 2025-11-25 only.

On the server, Rafael changes the missing-drawing reply to `-32602` and removes any use of `-32042`. On the client he keeps the handler for `-32002`, because clients SHOULD still accept that code from servers implementing earlier versions.